**Stop asking about the build tools**

Rafael's monorepo uses Bazel, Yarn and an internal MCP server, and he wants every session to use them without an approval prompt. He hesitates to pass his own list, fearing that it would wipe out the rules sessions already receive.

It won't. In Claude Code self-hosted environments (public beta on Team and Enterprise plans), he appends `--allowed-tools` after `"$@"` in the wrapper script, the executable that the runner starts in place of Claude Code:

```bash
#!/bin/bash
exec "$CLAUDE_RUNNER_CLAUDE_BIN" "$@" --allowed-tools "Bash(bazel *) Bash(yarn *) mcp__internal__*"
```

List flags such as `--allowed-tools` and `--disallowed-tools` accumulate across occurrences rather than overriding, so his rules apply on top of any that Anthropic's control plane sends. For the same reason, a shorter allow list removes nothing. To narrow what sessions can do, Rafael appends `--disallowed-tools`, which denies tools even if another rule allows them.